# Decision Guide: Which Part of AI Fluency for Scientists Addresses Your Need?

The Claude Academy course AI Fluency for Scientists (beta) has six sections. This guide matches a situation to the section that covers it.

**You have not yet given an AI any of your work.** See *Lay the groundwork*. The course advises planning first how you will collaborate with the AI, and setting rules for what data you are comfortable sharing with it.

**The answers you get are generic.** See *Give AI the context and goals it needs*. According to the course, AIs tend to answer generically unless they have context about your work. This section shows how to supply your research, methods and goals and how to make that context persist between sessions.

**You want better results from any AI tool.** See *Build good habits for working with AI*, which ends with seven habits that keep the thinking and decisions yours.

**The AI helps only while you sit with it.** See *Learn to work agentically*. In a chat you direct every step, so time is saved only while you are present. This section teaches handing over a whole workflow and knowing whether to trust the result. You finish with a tested skill and an agent that reports on your field weekly.

**You are unsure how far AI can go today.** See *Find the edge of Claude's evolving capabilities*.

**A new model is out and you don't know if it matters.** See *Set benchmarks for the progress that matters to you*. Models are released often, and their public scores say little about your own work. A personal benchmark tells you in minutes whether a new model is better at your tasks, and you decide in advance what to do when it is.